Quality is not the only thing that can sway a model grading responses in a Claude API eval. Its verdict can follow the slot a response occupies in a pair, the response's length, its resemblance to what the grader's own family would write, or a tag marking it as the reference, baseline or human answer. In that order, these LLM-judge risks are called position bias, verbosity bias, self-preference and label deference, and a judge setup should defend against all four.